# How sandboxed shell commands reach the network in Claude Desktop on 3P

Claude Desktop on 3P runs the commands of a task, such as `curl`, `pip`, `npm` and `git`, in the sandboxed shell, an isolated environment with its own proxy behavior. Three things decide where those commands connect: the platform, the type of proxy, and the `allowedEgressHosts` setting.

The platform comes first. On Linux, sandboxed commands use no proxy and connect directly. On macOS and Windows, they can follow a PAC (proxy auto-configuration) script, but only while the sandbox holds its copy of that script.

The proxy type matters on macOS and Windows because the shell skips SOCKS proxies. If the PAC script returns nothing but SOCKS proxies for a host, commands reach that host directly. If the OS proxy settings name only a SOCKS proxy, every host is reached directly. An administrator corrects this by having the script return a `PROXY` or `HTTPS` entry for each host that must be proxied, or by pinning a proxy from managed configuration.

The `allowedEgressHosts` setting applies inside the sandbox on every platform and sits in front of any proxy. With a list of hosts, all network access passes through a filter inside the sandbox, and a program that ignores proxy variables cannot get around it. A `*` in the list switches the filter off, and commands then open their own connections. On macOS and Windows they receive the proxy only as `HTTPS_PROXY`, `HTTP_PROXY` and `NO_PROXY`, so a program that disregards those variables connects directly.

Proxy settings route traffic and do not enforce a path. On an open network, a misconfigured or unreachable PAC script can quietly lead to direct connections. A guarantee that traffic leaves only through the proxy requires blocking direct egress at the firewall or secure web gateway and allowing only the proxy.